Marek copied a policy onto a Linux build server and into a colleague's WSL distribution, hoping HTML previews in the Claude desktop app would stop executing scripts. They still run.

He put the key in the wrong place. `disableRemotePreviewScripts`, which keeps scripts from running in HTML files opened in SSH or WSL sessions, has managed scope, and the desktop app doesn't read it from the remote machine or from the WSL distribution. It belongs in the managed settings that the desktop app receives:

```json
{
  "disableRemotePreviewScripts": true
}
```

Testing from a terminal won't show anything either, because the Claude Code CLI ignores this key. Left unset, which is the default, it has no effect, and `false` doesn't turn scripts off. It requires Claude Desktop v5.1231.0 or later for the Browser pane and v7.37095.0 or later for the file pane.